Classmethod is a Japanese cloud integrator that took up Claude Code for AI-driven development. Claude Code is a command-line coding tool, and Classmethod adopted it to help its engineering teams overcome chronic labor shortages. According to Anthropic's customer story about the company, Classmethod reached productivity gains of up to 10x by working this way.